Production deploys call for a different federation rule than everyday CI. When such a GitHub Actions job needs the Claude API, Workload Identity Federation (WIF) can exchange its GitHub identity token for an Anthropic access token only if the run targets the right deployment environment. Set that up in two places. In GitHub, add required reviewers as a gate on the environment. In the WIF rule, point the subject match at that environment with `subject_prefix: "repo:your-org/your-repo:environment:production"`.